The `Authorization` header holds different things in MCP requests from self-hosted Claude Managed Agents, depending on the agent's MCP server entry. An entry with `auth` puts the agent identity token (the signed JWT naming the agent) there as `Authorization: Bearer <token>`. An entry with `agent_token_header` keeps the vault credential in `Authorization`, exactly as an entry with neither field does, and moves the token to a separate `Agent-Identity-Token` header. That second header carries the token with no `Bearer` prefix.